# Migration guide: moving Claude's browser from your machine into a container

This guide is for agents built on the beta browser toolset in the Claude Python or TypeScript SDK, where the browser has so far run beside the code that calls the API.

**1. Move only the browser.** Give each session its own minimal-privilege container or VM. Use a non-root user and, where the browser permits, a read-only root filesystem. The API-calling code holds your API key and the conversation, so it belongs outside.

**2. Strip the container.** Remove credentials from its environment and launch with a fresh browser profile. Drop every host mount except upload and download directories you configured. Remove any filesystem shared with another tool that Claude can call.

**3. Reclassify the browser as remote.** The toolset doesn't move with the browser. Whether you use the tool runner or call `tool_result` (TypeScript: `toolResult`) yourself, the toolset runs in the API-calling process. The two no longer share a filesystem, so the rules for remote and hosted browsers now apply. The SDK can't detect this change.

**4. Revisit uploads.** `BetaLocalFilePolicy` (TypeScript: `BetaNodeFilePolicy`) still checks paths on the SDK process's filesystem, while the browser uses its own. Keep `file_upload` off until the driver, your code that operates the browser, has a `BetaFilePolicy` of its own that checks upload paths where the browser runs. That policy vets each upload's paths and document IDs, and it decides whether Claude sees a download's path.

**5. Revisit downloads.** Make the browser refuse them unless its own host has the confined download setup.